A data analyst inherits a folder of tests for a customer service assistant. One file checks whether the front-door agent sends each message to the right specialist, and he asks whether it can show that a redesign with one main agent is better or worse. The as-tool plan for the support-desk example in Anthropic's single-agent-loop-kit faced the same file, `evals/routing_accuracy.jsonl`. It records which subagent the router picks first, holds 8 inputs and has no runner. The plan, audited on 2026-10-09, left it alone and did not use it to compare designs. Its reason was that a single loop, where one main agent handles the request itself, has no route to grade. Designs were compared on task completion in `evals/golden.jsonl` instead.